# How the Ralph Loop Plugin Works

Ralph Loop is a plugin for Claude Code, kept at `plugins/ralph-loop` in Anthropic's `claude-plugins-official` repository on GitHub. It implements the Ralph Wiggum technique, a way of running iterative, self-referential AI development loops.

## The original idea

The methodology rests on continuous AI agent loops. Geoffrey Huntley describes it in the phrase "Ralph is a Bash loop". He means a simple `while true` that feeds an AI agent a prompt file over and over, so that the agent improves its work until it is complete. The technique takes its name from the character in The Simpsons and stands for persistent iteration despite setbacks.

## The plugin's mechanism

The plugin moves that loop inside the current Claude Code session, so no external bash loop is needed. It uses a Stop hook, a script at `hooks/stop-hook.sh` that intercepts attempts to exit. The user types one command:

```bash
/ralph-loop "Your task description" --completion-promise "DONE"
```

Claude Code then works on the task and tries to exit. The Stop hook blocks the exit and supplies the same prompt again, and this cycle repeats until completion.

## Why repetition makes progress

An identical prompt does not mean an identical situation. The prompt stays fixed from one iteration to the next, but the work done so far persists in files. Every new iteration sees the modified files and the git history. The plugin's README calls this a self-referential feedback loop: Claude improves autonomously by reading its own past work in files.